`inference_geo`, the setting for where Claude's model inference runs, is configured in different places depending on the Claude Platform product. The Messages API reads it from each request or falls back to a default set for the workspace. Claude Managed Agents pins it in the agent's model configuration, and a session can override that pin when the session is created.